Word (By Anthropic), an extension in the Claude plugin marketplace, controls Microsoft Word by means of macOS AppleScript automation, the scripting mechanism through which it drives the application. Access is not automatic. Before the extension can reach Microsoft Word, the user has to give explicit permission through macOS security prompts. Only after that permission is granted does Claude work with Word through the extension.